**Empty progress update blocks**

A progress update block is a `thinking` block that holds a note written before a tool call by a supported Claude model, such as `claude-opus-5-6`. The feature is in beta on the Claude API. An update block can be empty with any value of the thinking `display` setting, including `"updates"`, `"summarized"` and `"titles"`. The application should show nothing for an empty update block.